Observability in Claude Managed Agents consists of three kinds of exposed data: logging, tracing and usage telemetry. Webhooks are a separate feature of the product. They involve registering an endpoint and verifying HMAC signatures, and they have a set of supported event types along with their own delivery semantics. Self-hosted sandboxes also make use of webhooks, in the form of webhook-driven wake.